**Why 3000 tokens is only a demo setting for chat compaction**

Three thousand tokens is too small a limit for a production chat application built on the Claude API, and developers copying the sample should raise it. The figure was kept low on purpose for a demo conversation of three questions about Python decorators. It appears in the November 2025 Claude Cookbook example of manual compaction (replacing chat history with a summary) for the Anthropic Python SDK, as `COMPACTION_THRESHOLD`, which is compared with each turn's `total_tokens` count:

```python
COMPACTION_THRESHOLD = 3000
if total_tokens > COMPACTION_THRESHOLD:
    ...  # request a summary and replace the history
```